**Usage analytics for Claude Team and Enterprise plans**

Usage analytics are the reports that let an organization on a Claude Team or Enterprise plan track team activity, feature adoption and spend from the admin dashboard. Detailed reports can also be exported for the organization's own analysis. On a Team plan, Owners and Primary Owners have access. On an Enterprise plan, access goes to Owners, Primary Owners and Admins, with one exception: Enterprise Admins can view all analytics except Spend.